**A payout that finishes ahead of the approver's reply**

Money can be paid out while the request to approve it is still unanswered. Two conditions produce this: the agent continues working as its approval call waits, and nothing other than that call restrains the refund. Asking a person is therefore not enough on its own, and the refund step needs its own hold. This scenario applies to Claude Managed Agents (beta) sessions that use async tools, in which the agent makes its tool calls from scripts.